An operations lead at a design agency is drawing up an inventory of what each add-on in the team's Claude setup offers. A colleague has suggested one for consulting experienced people on business questions, and she needs its exact list of tools for her notes.

The add-on is SuperMe, a connector in the Claude marketplace, and its listing shows ten tools:

- `ask`
- `ask_read`
- `people_search`
- `people_profile_read`
- `file_upload`
- `file_read`
- `work_group_list`
- `work_group_create`
- `work_group_update`
- `work_group_delete`

She can record them in four sets by name: two ask tools, two people tools, two file tools and four work group tools. Several of the names line up with what SuperMe says users can do in Claude, such as asking a business question, searching profiles and work groups, and asking individual SuperMe profiles.